**Q: Kind of an odd one. My app builds prompts with the TypeScript Agent SDK, and some begin with a slash or contain things like @src/app.ts. I want Claude to get the literal text. Is there a switch?**

There is: set `client_composed: true` on that `SDKUserMessage`. Claude Code then passes the message text through exactly as written. `@path` mentions aren't expanded, and text beginning with `/` isn't run as a command.

If every message should be treated this way, turn on the `verbatimPrompts` option; while it's on, the SDK sets `client_composed` on each message for you. Check both versions before relying on the field, because it needs TypeScript Agent SDK v0.3.280 or later as well as Claude Code v2.1.248 or later.